Restricting an MCP host to particular ports on a self-hosted Claude Managed Agents server means writing one `host:port` line per port and leaving out the plain hostname, which would permit every port. Mixing the two forms for one host is a startup error, and the place to fix it is `mcp.allowed_hostnames` (`CMA_MCP__ALLOWED_HOSTNAMES`). On Docker Compose the restart command succeeds even when the server can't start, so confirm that the status shows `healthy` after an edit:

```bash
docker compose restart cma-server
docker compose ps cma-server
```